The Verification Portal shows a car-rental company's AWS account as Linked, and the developer of its vulnerability triage bot expected Cyber Verification Program access right away. Nothing has changed.

A linked cloud account proves that you administer an AWS account, Google Cloud project, or Azure subscription, and it covers the platforms inside that account. Here that means Amazon Bedrock and Claude Platform on AWS in this one AWS account. Coverage isn't approval, so the developer checks three things:

1. The organization must be approved for the program. Each Anthropic program needs its own approval.
2. The platform must offer the program, because a link can't make it work elsewhere. The Claude Help Center lists the platforms for the Cyber Verification Program.
3. After approval, its access levels get turned on per account under **Access on linked accounts** on the program's page. A change can take some time to arrive.